**The jq fallback in `api-policy.sh`**

`api-policy.sh` is Claude Academy's example of a Claude Code `PostToolUse` hook that checks API endpoint files after an edit. It needs jq to read the edited file's path. When jq is missing or fails, the script prints a notice to stderr and exits with code 2, which puts the notice in front of Claude so that Claude knows the edit went unchecked.

```bash
file=$(jq -er '.tool_input.file_path') || {
  echo "API policy hook: jq is missing or failed, so this edit was not checked." >&2
  exit 2
}
```